**For a usage timeline I need Claude Managed Agents sessions in the sequence they were created. Is there a server-side sort, or do I reverse the list myself?**

The server can do it. `GET /v1/sessions` (beta) takes an `order` query parameter that sorts by creation time. Set it to `asc` to get the oldest sessions first:

```
GET /v1/sessions?order=asc
```

The other value, `desc`, returns the newest first and is what you get when you omit the parameter. Choose the direction before you start paging. A `page` cursor encodes the `order` of the request it came from, so reusing one with the opposite direction returns a 400 error.